A developer working on an invoice-extraction service sketches an elaborate setup for improving it: one helper agent edits the prompt, a second logs the edit, a third runs the tests and a fourth studies the results. He asks how to arrange all four.

The eval hill-climbing loop started by `/claude-api hillclimb`, which repeatedly changes an app and re-scores it on a fixed eval, is simpler than his sketch. It uses only one subagent, the analyzer, which is spawned when useful, including while a background eval run is in progress. The quick steps of a round are done in the main session: applying the change and writing the record of it to `vN/change.*`. The eval run has no subagent either. In an interactive session it is launched as a background `Bash` call that runs the eval command directly.